A Claude Code plugin is a single installable unit with one version. It bundles the pieces of a Claude Code setup that would otherwise be shared by hand: skills, subagents, hooks and MCP server configs. It can also carry less common components, including language server protocol servers, background monitors and themes. Plugins are the way Claude Code packages a setup and moves it from one person to the next, so a teammate gets the whole thing from one install.